**Why Claude Code knows rules you didn't type**

A short request in Claude Code can arrive with extra project information attached, such as the test command or the preferred indentation. That happens because Claude Code takes the text of one particular Markdown file and appends it to the user's prompt. The file whose contents get appended this way is CLAUDE.md, which gives Claude Code persistent memory about the project.